**Questions and answers: where tool results go and how Claude pairs them with requests (Claude API)**

*My code produced the output, not a person. Which role does the message use?*
The user role. On the Claude API, tool output is returned in a tool result block, marked `"type": "tool_result"`, and that block sits inside a user message. Its purpose is to tell Claude what happened when your application ran the tool.

*Will a response contain only one tool call?*
Not necessarily. Claude can ask for several in the same response, each as its own tool use block (the block that requests a function call). A user who asks "What's 10 + 10 and what's 30 + 30?" might trigger two blocks for a calculator tool. In Python, code that expects this case can gather all of them by type:

```python
tool_uses = [b for b in response.content if b.type == "tool_use"]
```

*How does Claude know which result answers which call?*
Through IDs. Each tool call has a unique one, and every tool result block repeats it in `tool_use_id`, which must match the `id` of the corresponding tool use block.

*Do results have to come back in the order of the requests?*
No. If Claude issues call `ab3` for 10 + 10 and then call `po9` for 30 + 30, a server can reply with the output 60 for `po9` followed by 20 for `ab3`. The matched IDs let Claude connect each value to its request whatever the sequence, so the requirement to meet is an exact ID on every result.